Sofia wrote a release-notes routine for her team's coding agent. It reads files, runs git commands and filters JSON with jq, and she would like to declare up front that those particular tools are cleared for use.

The Agent Skills format provides the optional `allowed-tools` field in `SKILL.md` frontmatter for this purpose. Its value is a single space-separated string naming the tools that are pre-approved to run:

```yaml
allowed-tools: Bash(git:*) Bash(jq:*) Read
```

The three entries are separated by spaces, not commas, and they are not written as a YAML list.

One caution applies: `allowed-tools` is experimental, and support for it may vary between agent implementations. Since Sofia's teammates use different agents, she cannot assume that each one treats the field the same way, and she tries the skill in each agent they use.